**Q: I'm porting an agent from TypeScript to Python. Where does the session store go, and what's the Python name for `startup()`?**

In the Python Claude Agent SDK, set the `session_store` field of `ClaudeAgentOptions` to your `SessionStore` adapter, the object that mirrors transcripts to your backend. With that field set, `query()` runs against the store. In this example, `my_store` is an instance of your adapter:

```python
options = ClaudeAgentOptions(session_store=my_store)
```

As for `startup()`, there is nothing to translate it to. That function accepts a `sessionStore` option in the TypeScript SDK, but Python has no equivalent. The other session operations, such as listing or forking, have separate store-backed Python functions, for example `list_sessions_from_store()` and `fork_session_via_store()`.